While cleaning up a Kubernetes cluster, an engineer at a video game studio remembers pasting an administrative key into a Helm install last quarter. That install linked Claude to the studio's bug tracker, and she is about to migrate it.

The key is a Tunnels API key, used to install a research preview MCP tunnel in claude.ai (Claude Enterprise). Helm records it in its release history Secrets, so it stays recoverable from the cluster until it's revoked.

She should ask someone with the Owner or Primary Owner role to revoke it before the migration starts. The Owner goes to **Organization settings > Tunnels** and clicks **Manage keys** under **Tunnels API**. The same request applies again after each later use of such a key.